**`WEBHOOK_SECRET_TOKEN` and the signaling URL**

`WEBHOOK_SECRET_TOKEN` is a value named in the troubleshooting advice of the partner-built Zoom plugin's RTMS Bot guide, which covers bots for Zoom Real-Time Media Streams (RTMS). When the connection closes immediately after the signaling handshake, the guide says to verify that this token matches the Zoom Marketplace configuration. It pairs that step with a check on the signaling URL, the WebSocket address Zoom sends in the `meeting.rtms_started` webhook. That URL has a short TTL (time to live), so it may already have expired.